To keep a dashboard current, Jonas has his application ask a server every few seconds whether its lists or any resources have changed. Most of those calls come back with nothing new, and he wants the server to tell him instead.

Subscribe and Notify, a message pattern in the Model Context Protocol (MCP) specification, revision 2026-07-28, fits this need. To receive change notifications, such as list changes and resource updates, the client sends a `subscriptions/listen` request. The reply is a long-lived stream of the notification types that the client requested.

Jonas removes his polling timer, sends one `subscriptions/listen` request for the notification types his dashboard uses, and refreshes the display as notifications arrive. He also handles disconnection: stream state is scoped to the request, so if the underlying channel is lost, the client re-issues `subscriptions/listen`.